**What sleep should go in my restart loop?**

*No Kubernetes, no systemd. I just relaunch my Claude Code self-hosted runner from a shell loop. What delay between restarts makes sense?*

Use a wait that grows, based on how long each run lasted. For a shell loop or your own supervisor:

* Start with a wait of five seconds.
* After each run that ended within a minute, double the wait for the next restart, up to five minutes.
* After a run that lasted a minute or more, go back to five seconds.

Consecutive short runs therefore wait longer each time until the five-minute cap. Tell someone when quick exits keep happening, and don't loop an on-demand runner, because its work order is single-use. Claude Code self-hosted environments are in public beta on Team and Enterprise plans.